**Q: I use the Claude CLI on my laptop, the SDK in one service, and plain HTTP in another. Is the key passed the same way everywhere?**

There are two patterns, depending on the tool. The Claude SDK and the CLI both read a Developer API key, the secret you create in the Claude Console, from the `ANTHROPIC_API_KEY` environment variable. Setting that variable covers your laptop and the SDK service.

The plain HTTP service has to put the key on each request itself, in the `Authorization` header after `Bearer`:

```http
POST /v1/messages
Authorization: Bearer YOUR_API_KEY
anthropic-version: 2026-10-21
content-type: application/json
```

If the key is scoped to the organization, each Claude API request also needs an `anthropic-workspace-id` header naming a workspace.